**Reaching Breezy Hire positions and candidates from Claude**

To view position and candidate data held in Breezy Hire, or to interact with it, a Claude user needs a link between Claude and the Breezy Hire instance where the data lives. A direct connection of that kind is what the Breezy MCP server provides. On the Claude marketplace, the server is listed as the Breezy HR MCP plugin.